**Who retries a mod call that was refused or dropped**

Claude Code doesn't resend a mod's call that was refused or dropped after the user stopped a turn. The mod has to save the arguments and try again itself, and refusals continue until the user next sends input. One attempt may not be enough: the interrupted turn, or a subagent's turn, can trigger the retry hook before the user has sent anything, and the call is refused once more, so the arguments must be saved again. The event to hook is `turn.complete`. For calls other than `$.prompt.submit` and `$.command.run`, this handling needs v2.1.304 or later.